**What does an MCP tool with a top-level array result actually look like?**

See `get-weather-forecast`, a demo tool in the `everything` server for SEP-2106, the Model Context Protocol (MCP) proposal created on 2026-01-06. Its `outputSchema`, which validates the result, is `z.array(HourlyForecastSchema)`, an array type at the root. Its `structuredContent`, the structured result itself, is the direct array `[{hour, temp, conditions}, ...]`, matching the proposal's motivating example:

```json
[
  { "hour": "09:00", "temp": 68, "conditions": "sunny" },
  { "hour": "10:00", "temp": 72, "conditions": "partly cloudy" },
  { "hour": "11:00", "temp": 75, "conditions": "cloudy" }
]
```

Under SEP-2106, a server returning an array this way must also emit a `TextContent` block with the serialized JSON for older clients. The proposal is Final and historical; the current MCP specification is authoritative.